**Q: Four of us at the same company are building separate features on Claude's Files API. I figured each developer gets their own storage allowance. Right?**

No. The Claude Files API counts total storage per organization, and the ceiling is 1 TB. When all four of you upload under one organization, your files draw on that same terabyte, so a teammate's large uploads leave less room for yours.

A second limit applies to each individual file: 500 MB is the maximum size. The two limits are independent. A 700 MB file is too large even when the organization's storage is nearly empty, and a pile of 100 MB files can still reach the 1 TB total. Deleting files is free, so clear out the ones you no longer use.